`event_start` and `event_delta` are the preview events of Claude Managed Agents live previews: the first announces an upcoming event, and the second carries incremental assistant text. Neither is ever persisted. They exist solely on the live SSE (Server-Sent Events) stream. Calling `GET /v1/sessions/{id}/events` does not return them, and no thread's event history contains them. The authoritative record of the assistant's text is the buffered `agent.message` event.